**Side-channel metrics in an eval of a Claude-powered application**

An eval of an app built on the Claude API consists of input examples, a way to run the app on each input, and a way to grade each output. The grade measures output quality, but the runner can also record side-channel metrics, meaning measurements taken on every case alongside that grade. The available ones are output length in words or tokens, the number of tool calls, whether the model refused, whether the response hit `max_tokens`, format adherence when the output is structured, cost, and latency.

Which of these to track depends on the product. The selection should follow from what matters for the flow being evaluated, and any hard product ceiling, such as "must answer in under 10 s", should be identified at the start of grading design. A flow with that ceiling needs latency on its list, while a flow that returns free-form prose has no structured format whose adherence could be measured.

The `/claude-api build-eval` workflow, a guided interview that produces a runnable eval, stores the selection as `perf_fields` in the file `_state.json`. Each selected metric becomes a column in the report's full viewer. It also appears in the status table of hillclimb, the step that iterates on an app to improve its eval score. Metrics left unselected appear in neither place.

Selection governs display only. The runner saves `model` and `usage` for each case no matter what `perf_fields` contains, which means a team that skipped cost at the outset can add `cost_usd` afterward.